**Q: What exactly does the browser `screenshot` tool capture, and what can be passed to it?**

In the Claude Platform's beta Messages API, the browser toolset's `screenshot` tool captures the current browser viewport. Its input type, `BetaBrowserScreenshotInput`, has one parameter: `tab_id`, an optional string or null that names the tab to act on. When `tab_id` is omitted, the tool uses the active tab, so an empty input object is enough:

```json
{
  "type": "tool_use",
  "id": "example_id_1",
  "name": "screenshot",
  "toolset_name": "browser",
  "input": {}
}
```

Coordinate targets in the same toolset are given in viewport pixels, which is the same frame as a full-viewport screenshot.